A purchasing manager opens a direct message from an inventory agent and his first question is why it came to him and did not stay in the usual team channel. The notify-templates skill in Anthropic's StockPilot workshop (anthropics/cwc-workshops) has a rule for this: "When you escalate beyond the default channel, add one line saying which threshold was crossed."

The default channel is `ops`, which receives almost everything. The skill's routing table lists the conditions for reaching further. The purchasing lead is contacted for a single purchase order over $25k, a deviation from the scored supplier, or new-supplier consideration. Finance is contacted only if one supplier's open-PO balance would exceed $100k or duplicate orders are suspected. If the manager's message concerns a large order, the skill has Claude include one line stating that the $25k single-order threshold was crossed.